A bootcamp student named Dele has just pasted four edits into `server.mjs`, the JavaScript file for his MCP server. One edit was a long HTML string, and another was a call with several nested braces. His habit is to restart the server and see whether it crashes, which is a slow way to find a missing bracket.

The edits add an MCP App, an interactive UI that the server renders inside a Claude conversation, using the MCP Apps SDK. Node has a quicker test for typos in such a file. From the `mcp-quickstart` folder he runs:

```bash
node --check server.mjs
```

Empty output is the good result, because the command prints nothing when the file parses. Once it stays silent, he stops the running server with `Ctrl+C` and starts it again with `node server.mjs` so that it picks up the edits.